An operations engineer wants to practise building an AI helper for incidents, but he has no spare monitoring system to plug it into and no wish to build one first.

The Ship Your First Managed Agent workshop, in Anthropic's anthropics/cwc-workshops repository, supplies that setting. It starts from a working Streamlit on-call dashboard for a fictional e-commerce stack. The Metrics, Logs and Deploys pages run out of the box from mock data, so he can click through them as soon as `streamlit run app.py` has started.

One piece is missing on purpose. Every page carries an SRE Agent panel, and at the start it reads "agent offline". Bringing that panel online on Claude Managed Agents is the whole workshop.